Kenji's checklist has one line: compare certificates with the neighboring team. His telescope-booking assistant at an observatory was briefly configured with the planetarium's ID. He checked the one planetarium deployment that is running and is ready to tick the box, although a second one is shut down.

The check is incomplete. In the cleanup after a Claude Enterprise MCP tunnel domain or ID correction, certificate authority (CA) fingerprints are printed for the corrected install and for each install of the wrong tunnel (the planetarium's), including stopped ones.

Each install is addressed by its own name. Helm commands normally use `mcp-tunnel`, and an install with another install name uses that name in its place.

If either planetarium install prints the same fingerprint as Kenji's, his CA stays on the planetarium tunnel. A revoked CA makes requests fail immediately on installs that still use it.